Fewer cache reads than before a deployment suggest that a Claude API prefix no longer lines up with what was stored. The cause could sit in the tools, the system prompt or the messages. Checking read volume is the recommended follow-up to any cache-invalidating change, and a decline calls for finding where the prefix diverged. Claude Platform supplies that location through cache diagnostics.